"Should I just take whatever version Cargo offers?" asks a developer whose Rust chess-analysis site has Claude explain blunders to players. The project has no tracing libraries so far, and she wants to print a record of each Claude request while testing.

For OpenTelemetry tracing with the Anthropic Rust SDK, the version is not a free choice. The OpenTelemetry crates have to match the version in the name of the SDK's Cargo feature. The feature `opentelemetry-0_33` calls for 0.33, so an application that doesn't use the OpenTelemetry SDK yet pins all three crates to it:

```bash
cargo add anthropic --features opentelemetry-0_33
cargo add opentelemetry@0.33 opentelemetry_sdk@0.33 opentelemetry-stdout@0.33
```

The second command installs the OpenTelemetry SDK with a console exporter, which prints spans, the records that the Anthropic SDK emits for each request it sends. Note the spelling: `opentelemetry_sdk` has an underscore and `opentelemetry-stdout` has a hyphen.